Holding a prompt constant across one model's turns is enough for some Claude models in a multi-model route and too little for others. The deciding question on the Claude API is whether one model reads another's thinking blocks while both verify that earlier history is unchanged. If so, text written for one model differs from the text the other's blocks were minted under, and the pair needs matching `system` and `tools`. Every other model can have its own unchanging versions. The verification involved is the preserved-thinking prefix check.